**`aws kms get-key-policy` and its three arguments**

`aws kms get-key-policy` is the AWS CLI command that prints the key policy of an AWS KMS key serving as a customer-managed encryption key (CMEK) with Anthropic. Pass the region in `--region`, the key's ARN in `--key-id`, and the value `default` in `--policy-name`:

```bash
aws kms get-key-policy \
  --region <REGION> \
  --key-id <KEY_ARN> \
  --policy-name default
```

The output helps with a failed verification and with a failed attach on Claude Platform on AWS.